Three days into her first job, a junior developer can't tell how the company's services connect or which libraries depend on which. She has read the team wiki and hesitates to interrupt colleagues again.

One answer is to ask the code itself. Anthropic's article "How to scale agentic coding across your engineering organization" names faster onboarding as a common application of agentic coding tools, which understand broader context and handle multi-step tasks. It says new engineers can query codebases directly to understand architecture, dependencies and implementation patterns. Her questions about how services connect and which libraries depend on which fall under the first two.

The article presents this practice as a complement to traditional documentation, so the wiki keeps its place. The benefit it states is a reduction in the time before new hires contribute meaningfully.